**Q: Picking a platform for a Managed Agents project that has to read webpages. Where is Claude's web fetch offered, and is it limited to certain models?**

Three platforms offer the web fetch tool in Managed Agents: the Claude API, Claude Platform on AWS, and Claude Models on Google Cloud (Anthropic managed). All models can use it on each of them. Microsoft Foundry lists web fetch only for the Messages API, whether the deployment is hosted on Azure or on Anthropic.

In Managed Agents, web fetch is part of the agent toolset and is on by default once the toolset is added. Domain lists (with no paths) and `max_content_tokens` go on the toolset's `web_fetch` entry. The `max_uses`, `citations` and `cache_control` settings are not available there.